**Can I answer MCP server input requests automatically in Claude Code so the dialog never shows up?**

Yes, with the `Elicitation` hook. Elicitation is how an MCP server requests structured input from you in the middle of a task, either through form fields it defines or through a link to open in your browser. By default, Claude Code displays an interactive dialog in the terminal whenever a server makes such a request, then passes your response back to the server. The `Elicitation` hook replaces that step by auto-responding to the request without showing a dialog.